At a logistics company, the help desk keeps finding dispatchers signed in to claude.ai on machines that were set up to use the company's own model provider. Tomás, the endpoint administrator, has been sending reminder emails and wants a setting that enforces the choice.

Claude Desktop has two deployment modes. Claude Desktop on 3P runs on the inference provider or bootstrap server (a server that delivers configuration) named in the organization's configuration. In standard Claude Desktop, users sign in to claude.ai. To stop users from switching a device between the two, Tomás sets the `deploymentMode` key in the managed source, such as an MDM profile or registry policy. It takes `3p`, `1p` or `any`. The dispatchers' machines call for `3p`, with the provider connection set in the same managed source. The key requires Claude Desktop 4.16336.0 or later.